An operations analyst at a furniture wholesaler wants an internal app that tracks deliveries. The data matters more to him than the screens, so he asks whether Claude, working through an app-building plugin, would have any way to run SQL or look at how the tables are laid out.

Floot, a Claude marketplace plugin for building and hosting apps, says in its listing that every project comes with a database. Its tools, the operations it offers to Claude, include four for databases and resources:

```
execute_sql
query_database
pull_database_schema
provision_resource
```

The names answer his question at the level of what is on offer. `execute_sql` and `query_database` refer to running SQL and querying the database, `pull_database_schema` refers to the schema, which is the structure of the tables, and `provision_resource` refers to provisioning a resource.